Confirming to a prospective client what the firm received and understood is the only job of one intake document, so it omits allocation or asset mix commentary, fees, and claims about performance or returns. In plain English it lists the account types reviewed (Accounts in Scope), what each account holds at a high level (Holdings Snapshot), and the sum over all accounts (Total Assets Under Review). Account numbers are excluded, as are custodian internals not needed to identify an account's type. This is the Prospect Summary, written by the prospect-intake skill in Anthropic's Claude for Financial Advisors plugin.